**Surely the role that does "review" has to open transcripts to do its job?**

*That was my assumption about the EFS S3 setup, and I expected the transcripts role to read them too.*

Neither role can. In the Amazon S3 setup for a customer-held bucket with Claude Platform's Enterprise Frontier Safeguards (EFS), the transcripts role has no `s3:GetObject` grant at all. It writes, lists and permanently deletes under `transcripts/`. The review role does hold `s3:GetObject`, but on two prefixes only, shown here with `RetentionBucket` as the stack's bucket:

```yaml
- Sid: ReviewReadsCasesAndResponses
  Effect: Allow
  Action: s3:GetObject
  Resource:
    - Fn::Sub: "${RetentionBucket.Arn}/review-cases/*"
    - Fn::Sub: "${RetentionBucket.Arn}/review-responses/*"
  Condition:
    StringNotEquals:
      aws:SourceIdentity: anthropic-efs-review-removal
```

`transcripts/*` is absent from that resource list, so a review session cannot fetch a transcript.